**I'm writing one Managed Agents module for teams on Claude Platform on AWS and teams on Google Cloud. What can go in the shared part?**

The Anthropic Terraform provider can use these Managed Agents resources on both Claude Platform on AWS and Claude Models on Google Cloud (Anthropic managed):

* `anthropic_beta_agent`
* `anthropic_beta_environment`
* `anthropic_beta_vault` and `anthropic_beta_vault_credential`
* `anthropic_skill` and `anthropic_beta_skill`
* `anthropic_beta_memory_store` and `anthropic_beta_memory`

Keep `anthropic_beta_deployment`, the resource for scheduled deployments, out of the shared part. Of those two platforms, it's listed only for Google Cloud. Each type with `beta_` in its name calls a beta API. Claude Managed Agents on Amazon Bedrock is a different platform with its own resource types, so this list doesn't describe it.